**Briefing: Getting Time Right in Claude for Manufacturing**

*Subject.* Anthropic's Claude for Manufacturing plugin joins one dataset out of a plant's existing systems and exports. Three parts of its `onboarding` skill bear on how time is handled.

*What the interview asks.* Group 4 of the onboarding interview is time configuration, which is asked and then tested, with the details kept in `time-config.md`. It covers the time zone of each data source, the shift pattern, the production-day boundary, cross-midnight attribution and the definition of planned production time. An offset self-check follows those questions.

*What IT must supply.* When the plant's maintenance system (CMMS) has no live connector, the skill provides an export specification with two timestamp columns, `opened_at` and `closed_at`. Both must be ISO 8601 with an offset:

```
2026-09-08T06:12:00-04:00
```

The stated reason is that naive timestamps, meaning those without an offset, break cross-system correlation. `opened_at` is always required. `closed_at` becomes required when the work order is closed; while the order is still open, the field stays blank and is never set to zero.

*What changes with several plants.* Time configuration is site-scoped, so the number of plants has to be known before anything that varies by plant is captured. Group 6 asks, "Is this one plant, or several?" If there are several, Claude is told to collect their names and ask which one is the default for a run that does not specify a site. Groups 4 (time), 5 (vocabulary and report depth) and 7 (capability profile and machining data) are then asked per site. The skill offers inheritance, in which a further site supplies only its differences, so the whole interview is not repeated.